Cheaper, faster and better are three goals a developer may have for a phased background run of many agents in Claude Managed Agents. For each of them, hold off on changing anything at first. The agent authored the workflow behind the run, so reading that workflow comes before any edit. This read-first order applies to workflow runs produced by the feature called dynamic workflows.